**Code review: an approval handler for Claude Managed Agents custom tools (TypeScript)**

The change under review moves a user-facing client to the reference custom tool loop, the restartable pattern for answering tool calls in Claude Managed Agents (beta). `approvedByUser` and `callTool` are the team's own functions: one prompts a person, the other executes the tool. `send` is the loop's helper that posts one event to the session.

```typescript
async function confirm(call: ToolCall, signal: AbortSignal) {
  const approved = await approvedByUser(call.name, call.input);
  await send(
    {
      type: "user.tool_confirmation",
      tool_use_id: call.id,
      result: approved ? "allow" : "deny"
    },
    signal
  );
}
```

**1. Pass the signal through.** In this loop the signature is `approvedByUser(name, input, signal)`, and likewise `callTool(name, input, signal)`. The third argument is an `AbortSignal`, and both functions should stop once it aborts. Change the call to `approvedByUser(call.name, call.input, signal)`.

**2. Check the credentials available to scripts.** The description says that the agent's scripts can read an API key. A script holding an API key, a Claude API access token or a self-hosted worker's cloud credentials can send its own `user.tool_confirmation` and approve its own call. Remove that access.

**3. If access can't be removed, add a record.** Save `approved` before the `send`, and have the code that runs tools execute an `ask` call (one needing approval) only if the saved answer allows it.

**4. Raise the dependency floor.** `package.json` must require `@anthropic-ai/sdk` 1.19.0 or later. Permission policies on custom tools first shipped in that version, and the loop depends on it.